**Q: Can I paste our whole `managed-settings.json` into the JSON box on the Enterprise Admin Console's Claude Code page and expect identical behavior?**

The format is the same, but the behavior won't be identical. From the console's JSON, Claude Code applies only a fixed list of settings and ignores every other one. Ignored settings include `permissions.allow`, `permissions.defaultMode`, `model`, `forceLoginOrgUUID`, `requiredMinimumVersion`, and `cleanupPeriodDays`.

The value matters as well. Claude Code ignores a switch that loosens a limit: `disableWorkflows` applies when it's `true`, while `disableWorkflows: false` does nothing. Go through your file key by key before relying on it, and expect restrictive settings such as `permissions.deny` and `permissions.ask` to carry over while those ignored keys don't.